**Question (integration developer):** Inbound SMS replies from couriers need to reach my dispatch agent. Plan: append each one verbatim as its own `user` message. We use async tools on the Claude Messages API with `claude-opus-5-6`. Objections?

**Answer:** Two. Don't send relayed outside text as a `user` message on its own, and have your code say where it came from, for instance "SMS reply from an outside courier".

The reason is the running call. With async tools you answer a slow call with `status: "running"` and send its result later. Until then, Claude sometimes takes outside text in a `user` message for that result, so plan for it on `claude-opus-5-6`. Whatever a courier's text says, risky steps should still depend on checks in your own code.